**Choosing a moderation approach when the rules will keep changing**

Product and customer needs evolve, and content moderation policies often follow. For a team running an established traditional ML system, each revision is costly: the work is laborious and consumes a lot of data. A team that expects its policies to gain new rules or see existing ones revised has good reason to use an LLM such as Claude instead, because Claude accommodates those updates with no need to extensively relabel training data.